**Q: People keep saying "multi-agent" at work and I nod along. What does it mean?**

Anthropic's guide to building effective AI agents describes a multi-agent architecture as one that coordinates multiple specialized agents to tackle complex problems beyond what a single generalist system can handle. Instead of one AI model doing everything, the task is decomposed into parts, distributed and executed across several agents. Those agents often have distinct expertise for specific types of queries. Once they've done their parts, their results are synthesized into one coherent response. The contrast is with a single-agent system, where one agent loops through planning, acting and adjusting until the task is done.